A contractor who installed an MCP tunnel in Claude Enterprise for a yacht-charter agency suggests letting the install credential lapse on its own, since nobody plans to use it again. The agency's developer wonders whether waiting carries any risk.

It does. That credential is the setup token, and for as long as it is neither revoked nor expired, anyone who holds it can add a certificate authority (CA) to the tunnel or revoke one. Keeping it alive gains nothing, because a running install has no need of it.

The token should be revoked the moment setup passes. That action belongs to an Owner, so the developer asks one to open the tunnel's page and revoke it under **Setup tokens**. Revoking leaves in place any CA that the token added, so the Owner also compares the installs' printed CA fingerprints with **Certificates** on that page.